A data engineer named Tobias switched off the million-token context in Claude Code months ago with an environment variable and forgot about it. Now his Sonnet 5 sessions compact much earlier than a colleague's, even though neither of them set a compaction size. His shell profile still contains this setting:

```text
CLAUDE_CODE_DISABLE_1M_CONTEXT=1
```

That variable explains the difference. When it is set and no auto-compact window has been chosen, Claude Code compacts sessions on models with a native 1M window, such as Sonnet 5 and the Fable models, at the 200K boundary. The auto-compact window is how full the context can get before Claude Code compacts the conversation. Without the variable, Sonnet 5 and the Fable models compact near 400K tokens by default, or later in some cases, which matches what his colleague sees.